Most of the week, a developer of a board-game rules assistant works in a sandbox workspace on Claude Platform. She sometimes needs a quick look at the live workspace, and on release day she stays there for hours. Both logins are already saved as named profiles in the `ant` CLI.

For the quick look, either of these uses the `live` profile once and leaves the default unchanged:

```sh
ant --profile live models list
ANTHROPIC_PROFILE=live ant models list
```

On release day she changes the default profile itself, and inspects her profiles to confirm:

```sh
ant profile activate live
ant profile list
```

The list marks the active profile with `*`. An exported `ANTHROPIC_API_KEY` or `ANTHROPIC_AUTH_TOKEN` overrides every profile however it was selected, except that from `ant` 2.17.0 a profile passed with `--profile` is not overridden.